Building an Azure AD (Microsoft Entra) token provider for Claude on Microsoft Azure AI Foundry uses two inputs: a credential first and a scope second. In TypeScript they go to `getBearerTokenProvider(credential, scope)` from `@azure/identity`. When the provider is meant for the `AnthropicFoundry` client in `@anthropic-ai/foundry-sdk`, the scope value is `https://ai.azure.com/.default`.

```ts
import { getBearerTokenProvider, DefaultAzureCredential } from '@azure/identity';

const azureADTokenProvider = getBearerTokenProvider(
  new DefaultAzureCredential(),
  'https://ai.azure.com/.default',
);
```